# Onboarding memo: where outside text may go in our support agent

Welcome to the team. Our agent runs on the Claude Messages API with async tools, meaning that we reply to slow tool calls with a `"running"` result, Claude continues, and we send the outcome later as a late result. You will touch two paths that carry text written by strangers.

**Path one is tool output.** Our tools return tickets, emails and fetched pages, and build logs would belong in the same group. An attacker who influences any of these might embed instructions meant to redirect Claude. The name for this is indirect prompt injection, and it's possible with every tool, async or not. We regard all output as untrusted: the first result of a call, its late result, and whatever other tools return in the meantime. The output lives in `tool_result` blocks. Please don't copy it into a `system` prompt or a plain user `text` block. This handling lowers the risk, and some risk stays.

**Path two is the `user` message.** Customers paste logs, and our application relays messages from other systems. With a call still running, Claude sometimes mistakes such text for that call's result, even though our real results travel only in `tool_result` blocks. When you write relay code, follow two rules:

- Have the code say where the relayed text came from.
- Don't send the text as a `user` message with nothing else in it.

For both paths, a risky step such as a refund can't depend on how Claude reads the text. Our own code is the main safeguard there.